Debugging Claude API federation often means looking at a token's issuer, subject, audience and lifetime, and that inspection belongs on the workload's own host. For a pod, enter the application container with `kubectl exec`. For a virtual machine or bare-metal server, act as the user that the workload runs under. A decoder website is off limits, because the token is a live credential: the JWT-SVID that Idira Secure Workload Access issues for use with Workload Identity Federation.